**We run an internal system and want Claude for Government to talk to it. How do I hook it up, and what if my browser can't reach that server?**

Add it as a connector of your own. A connector is what lets Claude reach another service. On the Connectors card in the Claude for Government web portal, select Add connector. Give the connector a name, enter the server's address, and choose how Claude authenticates.

Next, Discover tools asks the server which tools it offers. An unreachable server doesn't stop you: if the server cannot be reached from your browser, type the tool names in by hand on the next step. From there you choose the products that receive the connector, set its tool policy, and save.